A frontend developer opens a chat app he has inherited and wonders how raw agent activity, such as streamed text and tool calls, turns into the bubbles and cards on screen. The app is the assistant-ui × Claude Managed Agents quickstart in anthropics/claude-quickstarts, and the answer lives in one file: `lib/managed-agents/reducer.ts`.

Each conversation in the quickstart is backed by one Managed Agents session, and that session produces an event log. The reducer folds the log into the messages that assistant-ui, the library drawing the interface, renders. Its README shows the mapping: `agent.message` becomes streamed text, and `agent.tool_use` becomes a terminal, search, or file / diff card. To see or change how an event appears in the thread, he reads the reducer.